**Q: I'm not a developer, just someone who lives in spreadsheets. A 2024 tutorial mentioned Claude for Sheets. Did people have to build a workbook from scratch to try it?**

No, a ready-made starting point existed. According to the evaluation set of the Claude Cookbook "Retrieval augmented generation" guide (July 2, 2024, written for Claude 3-era models), a user could get started with Claude for Sheets by making a copy of Anthropic's pre-made Claude for Sheets workbook template. The key step was copying that template, which gave you a prepared workbook to begin from. This describes how things stood in July 2024, when that guide was published.